**Q: I'm new to the enterprise side of Claude and a coworker mentioned Enterprise Frontier Safeguards. My guess is that it drops zero data retention so that Anthropic can watch for abuse. Is that the trade?**

No, Anthropic describes it as offering both. In its announcement of September 1, 2026, Anthropic said that Enterprise Frontier Safeguards (EFS), when it is ready, will combine the privacy of zero data retention with safeguards for detecting misuse. Privacy and misuse detection are presented as parts of one offering, not as alternatives. Note the future tense: on the announcement date EFS was not ready, eligible customers could only request access, and the rollout was set to start later that fall.